`new ThinkingConfigEnabled { BudgetTokens = N }` is how the Anthropic C# SDK enables thinking on older Claude models, those before version 4.6. `BudgetTokens` is the thinking budget, and it has two bounds: the minimum is 1024, and the value must be less than `MaxTokens`. The following lines of a `MessageCreateParams` initializer satisfy both.

```csharp
MaxTokens = 16000,
Thinking = new ThinkingConfigEnabled { BudgetTokens = 1024 },
```